**Change log with rationale: input cleanup for a market-briefing bot on the Claude API**

The bot takes analysts' pasted notes, fetches web pages and writes short briefings. It recently moved from an older Claude model to a newer one with its prompts unchanged. Four changes followed.

**Audited the prompt text.** Prompts written for an older model make a newer one over-work, so we ran the `prompt-audit` subcommand and reviewed its report and proposed diff. Anthropic's support-desk evaluation supports the effort: unaudited prompts carried over to the newer model cost noticeably more per ticket for the same accuracy, whereas audited prompts were cheaper and, in one migration, more accurate. A small, recently audited prompt surface can skip this step; ours was large and untouched.

**Removed the "Available tools" paragraphs from the system prompt.** The tool schemas render into every request already. The prose copy only inflated the prefix.

**Adopted dynamic filtering in the web fetch tool.** Fetched pages were bringing boilerplate along, and dynamic filtering keeps it out of Claude's context.

**Gated pasted notes.** Analysts can paste any amount of text. The token-counting endpoint now counts the notes first, and oversize ones are truncated, summarized or routed to the Files API. That endpoint rejects server tools, so for requests that include them we read billed input from a `max_tokens: 1` request. Such a call is tiny but paid.

**Rollout.** Edits to `system` or `tools` were applied to new conversations only. A conversation already in flight would pay for a restarted cache and, on models that run the preserved-thinking check, would be left with invalid thinking blocks in its history.